A member of a Team or Enterprise organization cannot have Claude search the internet until the capability is enabled for the whole workspace. That step belongs to an Owner or Primary Owner, and it happens in Organization settings > Capabilities (https://claude.ai/admin-settings/capabilities). Afterward the choice passes to individual members, each of whom can select "Web search" when beginning a conversation and turn it off in chats with no need for it. The exception is the new Claude experience, which has no web search toggle for members to set.